At a terminal, a user can answer Claude's clarifying question by typing `1`, typing `1,2` when `multiSelect` is on, or typing free text such as "jquery". A Claude Agent SDK handler prints the `header`, `question` and numbered options, converts numbers to labels joined by `", "`, keeps other text unchanged, and returns `questions` with `answers`. The callback reaches this handler by matching the tool name `"AskUserQuestion"`. This Python loop uses `parse_response`, an app-defined helper that does the conversion:

```python
for q in input_data.get("questions", []):
    print(f"\n{q['header']}: {q['question']}")
    options = q["options"]
    for i, opt in enumerate(options):
        print(f"  {i + 1}. {opt['label']} - {opt['description']}")
    response = input("Your choice: ").strip()
    answers[q["question"]] = parse_response(response, options)
```